In the close-month skill of Anthropic's small-business plugin, Step 1 runs month-end-prep to close and reconcile the books, and the skill says of it: "This step owns the numbers." Nothing later in the chain recategorizes a transaction or restates revenue. The later steps, cash-flow-snapshot for the forecast and report-builder for the close packet, only cite the closed books.